A chat user who types "also check the web package" while tests run in the background needs a prompt reaction from an async tool loop on the Claude Messages API. The loop should quit waiting, whether it is holding a `wait` call or idling after Claude ended its turn. The new text is kept apart from tool results and placed behind them in the `user` message. Anthropic's Python tutorial doesn't do this: it sends a single opening message. The piece to rework is the helper that rebuilds the last message from results alone, `add_results`, which should assemble every `user` message.